After an issue is filed, it is first labeled and categorized, then the maintainers may come back with clarifying questions. A proposal next hears whether it fits the maintainers' roadmap, and anything accepted is scheduled for work or pull request review. The Claude Cookbooks Issue & Contribution Guidelines name these four steps Triage, Discussion, Decision and Action.